**Most of what our analysts need sits in Snowflake, Databricks and a few in-house systems, not at market data vendors. How would Claude reach that?**

Through connectors. Anthropic's guide "The AI investment firm" describes two groups of them. The first comes with Anthropic's financial services plugins and covers data providers such as FactSet and Morningstar. The second group, the one relevant to you, links Claude to Snowflake, Databricks, and the firm's own systems. Those links run through the Model Context Protocol, abbreviated MCP.